A plugin marketplace can collect warnings and still pass validation in the Claude Plugins API. Passing takes two things: a well-formed `marketplace.json` and no plugin that synchronization into claude.ai would skip. The boolean recording this in the validation report is `valid`. How many plugins the file declares appears in `total_plugin_count`, which falls to 0 if `marketplace.json` was unreadable. Validate Plugin Marketplace Archive returns both fields to Claude Enterprise organizations, provided HIPAA readiness is not enabled.